The SuperBooks listing in the Claude marketplace names several things its connector for Claude does not involve. No purchases are made in-chat, no images, video or audio are generated, and no ads are served. It also states that the connector works on every SuperBooks plan. SuperBooks is bookkeeping software for freelancers and small teams.